**Unattended work in Claude Code that isn't multi-agent**

Not every hands-off job in Claude Code involves dividing work among agents. If you need a single shell command to proceed while the conversation stays free, no agent has to be created; that is a background bash command. If you need a session to start at scheduled times, in the cloud and not as parallel work on your own machine, that is a cloud scheduled task. Neither is one of the five approaches for running agents in parallel.